**Persistence and resume under preserved thinking**

Persistence code stores a Claude API conversation and replays it later, and it can introduce edits in two ways. First, the conversation may round-trip through a database or ORM, with the replay rebuilding messages from those objects rather than from the stored wire JSON, the JSON actually exchanged with the API. Second, a restart, resume, deploy or new template version may re-render the system prompt or opening message. Both can break preserved thinking on models such as Claude Fable 5.1, Claude Mythos 5.2 and Opus 5.5+, which require earlier content to match each `thinking` block's `signature`.